**Q: People log in through the Claude apps gateway and immediately hit "token expired / not yet valid". How can a token that new be invalid?**

One cause is clock skew, meaning the gateway host and your identity provider disagree about the current time. The Claude apps gateway validates the time claims in the id_token it receives at sign-in, and `oidc.clock_skew_seconds` sets how much drift it tolerates. The default is `0`, which is strict and allows no drift.

If skew between the host and the provider is producing these errors right after sign-in, raise the value in `gateway.yaml`. The number below is only an example:

```yaml
oidc:
  clock_skew_seconds: 30
```